**Trying to draw an access diagram for my customer's EFS bucket. What arrows go from the review role to `review-responses/`?**

Two, and both are read-only. In the Amazon S3 Terraform setup for Enterprise Frontier Safeguards (EFS) on Claude Platform, the review role reaches `review-responses/*` through:

- `ReviewReadsCasesAndResponses`, which allows `s3:GetObject`
- `ReviewListsCasesAndResponses`, which allows `s3:ListBucket` for that prefix

Each applies to any source identity except `anthropic-efs-review-removal`, so a session using the removal identity has neither. No statement in the review policy writes to `review-responses/*`, deletes from it or lists its versions.

Note on your diagram that it's based on the review-only copy. The file that your customer runs comes only from the **Connect storage** dialog box.